**`validate_repository`: rules for `repository_url`**

`POST /v1/organizations/plugin_marketplaces/validate_repository`, part of the Plugins API for Claude Enterprise organizations, checks a public GitHub repository before you connect it as a plugin marketplace. Its `repository_url` field is required and must have the form `https://github.com/{owner}/{repo}`, with an optional `.git` suffix. The endpoint answers `400` when the URL is absent, runs past 2,048 characters, embeds credentials, points to another host, adds a path such as `/tree/main`, or uses a port other than 443 or 80. A body that is not a JSON object, or that holds a field besides `repository_url` and `ref`, also gets `400`.